**Q: Where's the form to apply for the Verified checkmark on my Claude connector?**

There isn't one. Anthropic offers no separate application for the **Verified** label. A submitted server is scanned automatically for policy compliance and, by default, approved as a Community connector for you to publish in the Claude Connectors Directory.

From there, Anthropic may escalate listings that are flagged as highly useful to Claude users to Verified review, and that escalation is assessed automatically. Verified review is higher touch and slower than the default path, and reviewers run a functional test of each tool. Verified connectors show a checkmark next to their name.